**`null` or absent: reading the cursor fields of a Managed Agents list response**

A JSON field can hold `null`, or it can be missing altogether, and Claude Managed Agents (beta) gives those two states different meanings. On list endpoints that use the `page` / `next_page` scheme, the response carries cursors, which are opaque values that a client sends back in the `page` query parameter to fetch another page.

| What the response shows | What it means |
|---|---|
| `next_page` holds a value | More results follow |
| `next_page` is `null` | There are no more results |
| `prev_page` holds a value | An earlier page can be fetched |
| `prev_page` is `null` | This is the first page of an endpoint that can page backward |
| `prev_page` is absent | The endpoint has no backward pagination |

At present `GET /v1/sessions` is the only endpoint that supports backward pagination. A parser that requires a `prev_page` key in every list response will therefore work on sessions and break elsewhere, so the field should be modeled as both optional and nullable.

The Anthropic SDKs do not use `prev_page` on the caller's behalf. Their auto-pagination travels forward only. To step back through sessions, application code takes `prev_page` from the response and supplies it as `page`:

```http
GET /v1/sessions?page=<prev_page value>
```

One more field is present only some of the time. Certain Claude API endpoints on the `page` scheme return a `has_more` boolean beside `next_page`, and others leave it out. Because the exact set of pagination fields differs by endpoint, the endpoint's own reference page is the place to confirm it before writing a response type.